# Troubleshooting: the GitLab webhook token for a synced plugin marketplace is gone

**Applies to:** plugin marketplaces that an organization syncs from gitlab.com or a self-managed GitLab instance through **Organization settings** on claude.ai. GitLab configurations are in public beta.

**Symptom.** You closed the **Finish webhook setup in GitLab** dialog before copying the token, or you no longer have the token you copied.

**Cause.** That dialog appears when the GitLab access token used by organization sync can't create the webhook for automatic sync. It supplies a webhook URL and a token for you to add under **Settings > Webhooks** in the GitLab project, and Claude reveals the token only once.

**Fix.** Get a new token by replacing the webhook. The previous token stops working when you do, so a webhook in GitLab that still holds it has to be replaced as well.

On claude.ai:

1. In **Organization settings**, open the marketplace from **Marketplaces**.
2. Beside **Sync automatically**, select **Configure webhook**.
3. Select **Remove webhook**. The dialog closes at this point.
4. Select **Configure webhook** a second time, then **Enable webhook**. The dialog now shows a new token.

In GitLab, with the dialog still open:

5. Go to the project's **Settings > Webhooks** and delete the old webhook.
6. Add a new webhook using the URL and token from the dialog, turn on **Push events**, and save.

**Prevention.** Have the GitLab project's **Settings > Webhooks** page ready before you select **Enable webhook**, and move the token into GitLab before dismissing the dialog.